Tax season drives the calendar at a bookkeeping app for freelancers, and the team freezes all changes from January through April 2027. The app's expense explanations come from Claude Fable 5, and the release manager needs to know whether the model could be withdrawn in the middle of the freeze.

The model's lifecycle details on Claude Platform answer this. Claude Fable 5 was released on June 9, 2026, and carries the status "Active (legacy)". Its retirement is set for not sooner than June 9, 2027, a year after release, so the whole freeze falls before the earliest possible date. "Not sooner than" marks a lower bound and does not announce the actual retirement day. Since Claude Fable 5.2 is the current Fable model, the team can plan a migration outside the freeze.